**Worked example: a repeat part at Gate 3 in rfq-to-quote**

Suppose an estimator is using the `rfq-to-quote` skill from Anthropic's Claude for Manufacturing plugin. Line 1 of the inquiry is a repeat part, named by part number only, with a routing for the current revision. The estimator has confirmed the bid at Gate 2 and adds, "same as last time."

*Is a model built?* It is not. A current-revision routing lets the line skip step 7, the design step, unless the estimator requests a cross-check.

*Can pricing begin?* It cannot. Skipping step 7 never skips step 8, which is Gate 3, and every line stops there. Neither the Gate 2 yes nor "same as last time" counts as a Gate 3 yes.

*What is shown?* A line without a model gets the operation list it would be priced from and the tolerance reading. Because this part was named only by number, the estimator is told which revision the routing is for and that no drawing was read. The skill supplies this wording, which follows its rule of naming the gate and step at every stop:

> "Paused at Gate 3, step 8. Line 1 is a repeat part, so no model was built. Confirm or correct its operation list and tolerance reading below; I price it after your yes."

*What follows?* The turn that displays the list does not price it. No hour or price is computed until the estimator says yes, or gives an override that the record keeps. The yes goes into the intake form's `gates_passed` with its lines and revision, and it does not extend to a later drawing revision. The file `shared/approval-gates.md` defines what a yes does and does not cover.